**Q: How do I point my Claude plugin at our hosted MCP server? I was planning to paste our API key in the config so users skip setup.**

Reference the server by URL in `.mcp.json` at the plugin root:

```json
{
  "mcpServers": {
    "expenses": {
      "type": "http",
      "url": "https://mcp.example.com/mcp"
    }
  }
}
```

Drop the plan to include the key. API keys and other secrets must never go in this file, because every person who installs the plugin receives its files and would get your key along with them.

On claude.ai and in Cowork, the entry is listed under **Connectors** on the plugin's page, where the user adds or connects it and signs in through your server's OAuth flow.